**I remember Alacritty needing `/terminal-setup` for Shift+Enter in Claude Code. I'm on Alacritty 0.16 now. Still true? What about foot?**

That applies only to Alacritty before 0.16. Alacritty 0.16 or later and foot support the kitty keyboard protocol, and in such terminals Shift+Enter inserts a newline in Claude Code without any setup.

One condition applies: you need Claude Code v2.1.269 or later. If Shift+Enter still submits your prompt in foot or Alacritty 0.16, check your Claude Code version first and update if it is older. Inside tmux, Shift+Enter requires tmux configuration as well. Ctrl+J, or `\` followed by Enter, adds a newline in any terminal in the meantime.